**Fork uses the upstream project’s name** is a Claude plugin directory finding for a forked plugin that hasn't been given a name of its own. Its result is a hold for a reviewer: the plugin can be submitted, and an Anthropic reviewer reads the held version before it can go live. Forks themselves are allowed in the directory. The way to avoid the finding is to set a new `name` in the fork's `plugin.json`.